"Just rank them," says the product manager of a debate-club prep app, asking which Claude model writes the best research packets. The developer replies that Anthropic's November 3, 2026 runs on the research benchmark DeepResearch Bench II give a ranking only on one basis.

On the 44 tasks that every setting answered and the judge fully graded, Claude Opus 5.5 at `medium` effort beat Claude Sonnet 5.5 at `high` by 2.4 points (95% interval 1.0 to 3.8). Claude Fable 5.1 at `high` led Opus 5.5 by 2.8 (1.4 to 4.3) and Sonnet 5.5 by 5.2 (4.0 to 6.5).

On all 50 tasks, with refused or stopped attempts scored 0, the order against Sonnet 5.5 is unclear: Opus 5.5 came in at -2.2 (-7.6 to 3.2) and Fable 5.1 at `high` at 0.2 (-5.5 to 5.9). Both intervals span zero.